Under the account-only systems rules of Anthropic's Claude for Financial Advisors plugin, the read, which looks up account data in a system such as a custodian, goes out with exactly the accounts the advisor confirmed. The dispatch, meaning the instructions the read is sent with, has to say two things. One is that the advisor confirmed these accounts. The other is that an account title that doesn't match the household's names is not a mismatch.